**Google Cloud shop here. I assumed Claude's PDF support behaves the same however we access Claude there. Does it?**

Not quite. PDF support is stable on both Google Cloud offerings, but they differ in how you can supply the file. Claude Models on Google Cloud (Google managed) accepts base64 sources only, so the PDF must be encoded into the request itself. Claude Models on Google Cloud (Anthropic managed) is stable without that restriction noted.

AWS splits the same way. Amazon Bedrock and Amazon Bedrock (bedrock-runtime) are stable but base64-only, while Claude Platform on AWS is listed as stable with no such note, as is the Claude API itself.